Kofi's review page shows the asks for new outside-tool hookups at his marketing agency, but its yes and no buttons do nothing yet. The backend is Rust, and he is looking for a generic update call to record each decision.

Connector requests in the Anthropic Rust SDK have no `update` method; each decision has a dedicated one on the beta resource `client.beta().organization().connector_requests()`. The yes button calls `approve(ConnectorRequestApproveParams)`, which sends `POST /v1/organizations/connector_requests/{directory_connector_id}/approve`. The no button calls `deny(ConnectorRequestDenyParams)`, which sends `POST /v1/organizations/connector_requests/{directory_connector_id}/deny`. Awaiting either returns a `BetaConnectorRequest`, so both handlers can render the result the same way.

```rust
// approve_params: ConnectorRequestApproveParams
client.beta().organization().connector_requests().approve(approve_params).await
```

```rust
// deny_params: ConnectorRequestDenyParams
client.beta().organization().connector_requests().deny(deny_params).await
```